An insurance-claims summarizer has run on Claude Opus 5.5 with a thinking setting the team chose after a week of testing. Now they are migrating to Claude Fable 5.2, and an engineer proposes changing the model and leaving the rest of the config alone.

The setting in question is effort, and it should not be copied over untested. Effort levels rank in the same order across Claude models, but the amount of thinking at a given level can differ from one model to another. A level name that hit the right balance on Claude Opus 5.5, or on Claude Fable 5.1, may therefore mean a different amount of thinking on Claude Fable 5.2.

The team should rerun its effort sweep, meaning the same claims evals run at several levels on Claude Fable 5.2. The starting point is `high`, the Claude API default for this model.